**`verification_portal_account_linked` activity (Compliance API)**

`verification_portal_account_linked` is an activity type returned by the Claude Compliance API at `GET /v1/compliance/activities`. It records that an account was linked to the organization in the Verification Portal. The string field `account_id` identifies the linked account and holds an AWS account ID, a Google Cloud project number, or a user profile ID such as `"uprof_01HX..."`. A companion field, `account_type`, gives the kind of account, and values may be added to it over time.